The Chariot plugin for Claude is built for nonprofits and their finance teams. According to its listing in the Claude marketplace, Chariot "brings your entire donation workflow—records, deposits, reconciliation, and reporting—into your conversation". Those four parts of the workflow are what the listing says a team can work on while talking with Claude.